`is_error: true` on a `tool_result` block is how a Claude API application answers a tool call that it chose not to run. One example is a batch of parallel tool calls executed sequentially, in which an earlier call failed. The skipped call still gets a result, matched by `tool_use_id`, with a brief explanation as its content:

```json
{
  "type": "tool_result",
  "tool_use_id": "toolu_02",
  "is_error": true,
  "content": "Not executed: the preceding write_file call failed."
}
```